**tres-rollup-rules: working rules for discovery**

The tres-rollup-rules skill, part of the TRES Finance plugin for Claude Code, finds groups of repetitive sub-transactions and proposes rollup rules for them. Three of its instructions govern how Claude does that analysis. Claude is to keep context small by using aggregations and never fetching full result sets. Discovery queries are to run in parallel where possible. Any clustering guidance from the user is to be incorporated when choosing dimensions.